**Finding out which skill or command name Claude Code refused**

Claude Code's startup notice about refused skill or command names gives a count without listing the names, and the offending character can be invisible, as a zero-width space is. The debug log solves both problems. It holds one line per refused name and spells out some hidden characters as codes, such as `\u{200B}` for the zero-width space. To get those lines, launch with `claude --debug` from your shell, then search the debug log for `[names]`.